**Question:** Pitch me: why summary indexed documents instead of traditional RAG with Claude?

**Answer:** Two advantages. It offers a more efficient way to rank documents for retrieval, and it uses less context than traditional RAG methods. Summary indexed documents is itself a kind of retrieval-augmented generation (RAG), an advanced one, so you are not abandoning retrieval. Claude first condenses every document in the corpus into a concise summary, then judges how relevant each summary is to the question being asked. The approach is aimed at exploring large document collections, especially where documents are big or where exact retrieval matters and basic RAG might fall short.